**Q: Steps for building a Claude Code plugin agent by hand?**

There are seven, according to the agent-development skill in the plugin-dev toolkit (anthropics/claude-plugins-official):

1. Choose the agent's identifier, using 3-50 characters, lowercase, with hyphens.
2. Write a description with examples, which tells Claude when to trigger the agent.
3. Select a model, usually `inherit`, which uses the same model as the parent.
4. Choose a color to identify the agent visually.
5. Define its tools if you are restricting access.
6. Write the system prompt, which is the Markdown body of the file.
7. Save the file as `agents/agent-name.md`.

The skill calls this manual creation and offers it as the alternative to AI-assisted generation.